A firm tests its engineering drawing software with an agent that clicks through dense panels on a large monitor. Screenshots have to be shrunk a lot, and the agent, running Claude Opus 4.6, misses more often than the team would like. They wonder whether a different model would help.

Model choice does affect click precision in Claude's computer use tool. Among the models that use the `computer_20251124` tool version, Claude Sonnet 4.6 is more mechanically precise at clicking than Claude Opus 4.6, and it holds up better when screenshots require heavy downscaling. Claude Opus 4.7 narrows the gap. Its click precision is roughly comparable to Claude Sonnet 4.6, and its higher resolution limit means less downscaling is needed.

Either model is a sensible one to try. All three support computer use only through `computer_20251124`, which is in beta and requires the `computer-use-2025-11-24` beta header.